`schema_enforcement_failed` is a Claude API `stop_reason` value meaning that Claude's output never matched the schema. A loop over the beta tool runner in the TypeScript SDK should stop on it and not retry. The comparison casts `stop_reason` to `string`, and the code throws a custom error that the catch block passes on.

```typescript
class TruncatedToolInput extends Error {}

if ((message.stop_reason as string) === "schema_enforcement_failed") {
  throw new TruncatedToolInput("output never matched the schema");
}

// catch block
if (err instanceof TruncatedToolInput) throw err;
```